**Q: Can I hand tool objects straight to `messages.create` in the Anthropic Python SDK? Separately, my credential token provider is async. Is that supported?**

Both are supported, starting in different versions. Version 1.5.0 (2026-09-10) began accepting tool objects directly in `messages.create`, `parse`, `stream` and `count_tokens`. It also added `Message.to_param()` and its beta counterpart `BetaMessage.to_param()`, and two credentials errors, `CredentialsError` and `IdentityTokenFileError`.

Async credential token providers came in the next release, 1.6.0 (2026-09-15). A project that needs direct tool objects and an async token provider together should therefore upgrade to 1.6.0 rather than stopping at 1.5.0.